**With a dynamic app, does the webapp-testing skill care whether my server is already up?**

It does, and that question is the branch point for dynamic apps in the decision tree of Anthropic's webapp-testing skill (anthropics/skills repository). When the server is not running yet, Claude is told to check the usage of the bundled server helper and then use it together with a simplified Playwright script:

```bash
python scripts/with_server.py --help
```

When the server is already running, the tree points to the reconnaissance-then-action pattern. Under that pattern the script navigates and waits for `networkidle`, takes a screenshot or inspects the DOM, identifies selectors from the rendered state, and then executes actions with those selectors.